`email:write:setting_delegate` is the granular OAuth scope for granting new delegate access on a Zoom Mail mailbox, according to the granular scopes reference in the partner-built Zoom plugin of Anthropic's knowledge-work-plugins repository. Three related scopes cover the other delegate endpoints: `email:delete:setting_delegate` revokes existing delegate access, `email:read:setting_delegate` gets one specified delegate, and `email:read:list_setting_delegates` lists the delegates on the mailbox. All four also appear with an `:admin` suffix, for example `email:write:setting_delegate:admin`.